**We're going back to our 0.16.x release of self-hosted Claude Managed Agents by redeploying it. My script filters sessions by creation date to decide what to save. Good enough?**

No, creation date is the wrong filter for that case. When you redeploy release 0.16.x or earlier, any session that ran after the upgrade can lose its `/workspace` files, regardless of when it was created. A session that predates the upgrade and ran once afterward is at risk too, and your script would skip it.

Filtering by creation time fits a database restore, where the sessions at risk are those created since the backup. For the redeploy, select sessions by whether they ran after the upgrade, and save the files that you want to keep to a separate `.tar` file for each session.